One reporting script has to reach three workspaces at a university press: journals, textbooks and audiobooks. Its author would prefer a single credential over juggling three.

A personal or service account Developer API key can be scoped to the organization. Such a key works in the workspaces where its owner's role allows API use, so every Claude API request must say which workspace it means, using the `anthropic-workspace-id` header:

```http
POST /v1/messages
Authorization: Bearer YOUR_API_KEY
anthropic-workspace-id: YOUR_WORKSPACE_ID
anthropic-version: 2026-10-21
content-type: application/json
```

The alternative is a key scoped to one workspace. That key works nowhere else, and its requests may omit the header. It also has two extra ways to stop working: the owner loses access to the workspace, or the workspace is archived.